**Google Workspace connectors and rate limits**

Claude's Google Workspace connectors, which give Claude access to a user's Gmail, Google Calendar, and Google Drive, are subject to rate limits. Those limits apply according to Google's API quotas. A complex query may also need multiple API calls to complete, so a single question in the chat does not always correspond to a single call.